**Comparison: how Claude for Manufacturing's floor-view setup treats each thing on a drawing**

When the daily-production-report skill of the Claude for Manufacturing plugin sets up a floor view (a schematic of the plant carrying machine figures), it starts from one definition: machines are labelled shapes. The treatment of everything else follows from that.

| Item | Treatment |
|---|---|
| Shape labelled with a name | One row in its zone's table |
| Shape labelled with a code such as `M-04`, on a drawing with a key | The key is read first and supplies the name for the match; the code stays verbatim, and the proposal credits the key |
| Box with no label | Counted, not assumed to be a machine; the user is asked whether it is one |
| Walls, dimension lines, utilities, doors, columns, aisle names, notes | Ignored |
| Label with no plausible asset | Listed once for the whole drawing |
| Asset in the data that no label matched | Listed once for the whole drawing |

The zone tables and the whole-drawing lists do different jobs. Zone tables follow the drawing's own order, one per zone or area and never one long list. A row gives the verbatim label, the read mark (`clear` or `unsure`), the position in plain words such as "Cell B, upper left", and the proposed asset with both spellings verbatim, as in `Haas VF4 #2` → `HAAS-VF4-02`. It also gives the reason: name, cell, or both. The candidates are drawn from the consolidated dataset's asset list and not from memory of earlier runs.

The two mismatch lists cover what failed to pair up, in either direction between drawing and data. The skill does not let them be empty by omission, so when both are empty Claude is to state that.